Whether a change handles empty input, null and overflow is an edge-case question that Anthropic's Engineering plugin raises during review. It also checks type safety, off-by-one errors, how errors are handled and propagated, and race conditions and concurrency issues. These five areas form the correctness dimension of the code-review skill, which is defined in the GitHub repository anthropics/knowledge-work-plugins.